**Sorting a Messages API web tool definition into keep and discard**

Turning a Messages API web tool definition into a Claude Managed Agents (beta) configuration means sorting its fields. The host filters go in the keep pile, since the `web_search` and `web_fetch` entries of the agent toolset use the same `allowed_domains` and `blocked_domains` names as the Messages API server tools. Three fields go in the discard pile because the toolset does not offer them: `max_uses`, `citations`, and `cache_control`.